A custom Claude for Government host, when Anthropic has provided one to an agency, is not the only Claude for Government host that the network has to permit. The agency must also let both Claude Desktop and the browser reach the standard Claude for Government host. The agency's Anthropic representative can supply the name of that standard host.